Two prompts for a SQL-writing assistant show overlapping error bars, and the engineer is ready to discard the new one. Yet reading the rows, he sees it does slightly better on almost every query. His eval set mixes trivial lookups with hard multi-table joins, so scores vary widely from case to case.

Hillclimb eval reports handle this with `PairedDelta` in the hillclimb state schema (v2). A `SplitScore` holds one variant's score on a split with an optional confidence interval, and comparing two of them is an unpaired comparison. `PairedDelta` subtracts the reference's mean from the variant's mean within each shared case and builds the interval over those differences. Between-case variance cancels, which makes the paired test more powerful. Two unpaired intervals can overlap while the paired delta is clearly non-zero, so he should read the `significant` flag under the variant's `paired` field before dropping the prompt.